Did the stored certificate authority (CA) actually sign the server certificate stored beside it? After setup has run in the replacement of a setup-created CA on a Claude Enterprise MCP tunnel, you answer that before going further. Output of `OK` lets the replacement proceed. Any other result means you stop and leave every revocation undone. This test is the beginning of the step named **Serve the new certificate**.